**Building a reading list with one system card link per Claude model. Should Claude Fable 5 and Claude Mythos 5 get two different URLs?**

No, both rows point to the same address: https://www.anthropic.com/claude-fable-5-mythos-5-system-card. That system card is a joint document covering two models, Claude Fable 5 and Claude Mythos 5, which is why both names appear in the URL. It contains Anthropic's safety evaluations and deployment decisions for the pair.

The two models are closely tied. Claude Mythos 5 is the same model as Claude Fable 5, with the same specifications and pricing, offered for defensive cybersecurity work to organizations verified through Anthropic's verification programs. Label the entry with the exact version numbers, because the models this card is for are Fable 5 and Mythos 5, while the current Mythos model is Claude Mythos 5.2.